A dental hygienist has drawn a coworker's name in the office gift exchange. The spending limit is fixed, and all she knows about him is that he bakes bread on weekends and cycles to work. She wants actual items she can buy, not a list of vague categories.

Gift Finder by Supraise, a plugin listed in the Claude marketplace at claude.com/marketplace/plugins/gift-finder-by-supraise, is meant for this kind of search. Its listing describes it as a way to "find the right gift for anyone." It works from two inputs: a description of the person and a budget. She would describe her coworker, with the baking and the cycling, and state the office limit. According to the listing, what comes back is real products from major retailers, which suits her need for something purchasable.